**On-call runbook: sorting dream errors by where they come from**

Use this when an alert reports a `failed` dream. Dreams are asynchronous Claude Managed Agents jobs, in research preview, that build a reorganized output memory store from an input store and past sessions.

**Step 1: find recent failures.** In the Python SDK:

```python
for listed_dream in client.beta.dreams.list(limit=20):
    print(listed_dream.id, listed_dream.status)
```

Results cover the workspace's non-archived dreams with the newest at the top. Pages hold 20 items unless you raise `limit`, up to 100, and the `page` cursor continues the listing. If someone has already archived the dream, set `include_archived` to `true`.

**Step 2: classify `error.type`.**

| Origin | Value | What happened |
| --- | --- | --- |
| Pipeline | `timeout` | The runtime budget was exceeded. |
| Pipeline | `internal_error` | The failure is unclassified. |
| Organization | `memory_store_org_limit_exceeded` | The memory-store cap was hit as the pipeline provisioned working storage. |
| Inputs | `input_memory_store_too_large` | The input store is over the pipeline's size limit. |
| Inputs | `input_memory_store_unavailable` | The input store was archived or deleted after the dream's creation. |
| Inputs | `input_session_unavailable` | An input session was deleted after the dream's creation. |

Other values can occur, because this list is non-exhaustive. Record an unfamiliar value verbatim in the ticket.

**Step 3: look at the leftover store.** A failed dream's output memory store stays as-is with whatever was written before the error, and a canceled dream's output persists too. Treat the contents as partial. Inspect them if they help the investigation, and clean the store up with the Memory Stores API when nobody needs it.